A build server was retired at a drone-mapping firm, and its key was shut off the same day. The firm has since restored a database backup from before the retirement, so that key works again.

Self-hosted Claude Managed Agents restores environment keys, the keys that workers authenticate with, along with the rest of the database. Each key that was revoked after the backup needs a second revocation. With the old server running and reachable at `http://127.0.0.1:8400`, the engineer runs `revoke-key`, passing the environment ID as `-env` and the key's ID as `-key-id`:

```bash
echo "$ANTHROPIC_API_KEY" | ./cma-server-admin revoke-key \
  -base-url http://127.0.0.1:8400 -env env_01595EKxaaTTGwwY3kyXdtbs \
  -key-id etok_01AbCdEfGhIjKlMnOpQrStUv -key-file -
```

She repeats the command for each key that the firm had revoked. The `list-keys` command of the same tool lists an environment's keys if she needs to review them first.